The authorization log of the Claude Tag gateway sample (anthropics/claude-tag-wif-gateway-sample) records the subject of every request whose token verified, including requests the gateway rejects as unmapped. An agent whose ID is not yet known gets a 403 on its first request, and its full subject can then be read from the log. The log can also show agents of other organizations, so a subject belongs in `config.yaml` only if it starts with the Subject prefix shown in the **Connect a gateway** dialog. Subjects pinned earlier should be checked the same way and removed if they do not match.